**New slides that follow the house template**

Mireille trains new staff at a hotel group. She drafts slide text with a chatbot, then spends the evening pasting it into the group's branded PowerPoint template, one slide at a time. She wants the slides to arrive in the right design from the start.

The tool for this is Claude for PowerPoint, one of the add-ins in Claude for M365, which brings Claude inside Microsoft 365 apps. Claude for PowerPoint reads slides, edits them, and generates new ones using the user's existing templates. Mireille opens her deck in PowerPoint and chats with Claude about it there. She might ask it to read the current onboarding slides, tighten the wording on the check-in section, and generate three new slides on handling late arrivals with the template she already has.